**Q: What seasonal swings does StockPilot's forecasting skill expect for outdoor gear?**

The `forecasting` skill in Anthropic's StockPilot workshop includes a calendar for sanity-checking numbers. From March to May, it expects footwear, packs, rain shells and trekking poles at 1.3–1.6× baseline. June to August is the peak quarter, with tents, sleeping, stoves and water filtration at 1.5–2.0×. Insulated apparel, optics and headlamps lift in September and October while tents and footwear taper. November and December bring the heaviest promos, and January and February have the lowest volume. A rolling mean lags a seasonal turn, so when the forecast horizon crosses a boundary, the skill says to lean on the forecaster subagent (its Path B) and mention the season.